**Q: Finished enabling Code Review for Claude Code. How do I know it works?**

Open a test pull request in one of the repositories you enabled. What you look for depends on the repository's trigger, the setting that decides when reviews run. With an automatic trigger, a check run named **Claude Code Review** should show up on the PR within a few minutes. With the Manual trigger, you start the first review yourself by commenting on the PR:

```
@claude review
```

Code Review is available on Team and Enterprise plans, but not for organizations with zero data retention enabled.